News about funding, acquisitions, product launches, leadership changes and competitive moves enters an account plan only under two conditions: Common Room holds thin data on the company, or the user asks for a search. The search then covers the last 30 days. If Common Room's data is rich and no search is requested, Claude leaves the step out. This rule is step 4 of the Common Room plugin's `generate-account-plan` command in anthropics/knowledge-work-plugins.